# Design note: tracking tool versions and beta headers

Our service builds Claude API requests from a registry of Anthropic-provided tools. Each record stores a `type` string and an optional beta header. This note explains why both fields exist.

**The usual case.** Most provided tools are versioned by a `_YYYYMMDD` suffix on `type`. A change in behavior, schema or model support produces a new dated version, and previous versions stay available, so a pinned record keeps working. Client tools such as `memory_20250818`, `bash_20250124` and `wait_20261101` (part of async tools) need only the `type`, with the header left empty.

**Dated type plus header.** The advisor tool, which runs on Anthropic's servers, needs both: type `advisor_20260301` and header `advisor-tool-2026-03-01`.

**Header as the version.** The MCP connector, also a server tool, is always declared as `mcp_toolset` with no date. Its versioning lives in the `anthropic-beta` header, and the value has to be one the platform accepts from `mcp-client-2026-11-21`, `mcp-client-2026-09-15` and `mcp-client-2025-11-20`. The registry therefore stores this header per platform.

**Header that depends on the version.** Computer use needs one record per version:

| `type` | Beta header |
| --- | --- |
| `computer_toolset_20260801` | None |
| `computer_20251124` | `computer-use-2025-11-24` |
| `computer_20250124` | `computer-use-2025-01-24` |

The first row is the stable successor to the two beta versions. Browser use has no such history: `browser_toolset_20260801` is its first version and takes no header.

**Model support.** Which models accept a tool differs by tool and by version, so each record also lists compatible models. For web search and code execution, the service can query the Models API to learn whether a model accepts the tool.